**How many tools ship with the Zite plugin for Claude, and what ground do they cover?**

The Zite plugin's listing in the Claude marketplace names 19 tools. Grouped by name, three concern databases, four concern tables and three concern fields. Six work with records in the ordinary way: `query_records`, `count_records`, `get_record`, `create_record`, `update_record` and `delete_record`. One, `aggregate_records`, handles aggregations. The last two, `bulk_create_records` and `bulk_update_records`, are bulk record operations. Together the 19 tools cover databases, tables, fields, records, aggregations and bulk record work in a user's Zite workspace.